Many messages that reach Amara, a customer success manager, are not problems at all. People ask what a feature is for or how others use it, and her bot treats each question like a bug report.

The Claude Cookbook recipe "Basic workflows" (December 19, 2024) gives this kind of help its own path. In its Python routing example, where each ticket is classified and passed to a team-specific prompt, the "product" route teaches rather than troubleshoots:

```python
"product": """You are a product specialist. Follow these guidelines:
    1. Always start with "Product Support Response:"
    2. Focus on feature education and best practices
    3. Include specific examples of usage
    4. Link to relevant documentation sections
    5. Suggest related features that might help

    Be educational and encouraging in tone.

    Input: """,
```

Amara can adapt this role, with its usage examples, documentation links and related-feature suggestions, for her own product. The recipe's code is a sample implementation, not production code.